Out of habit from shipping libraries, Dmitri tags every release. He cut a release branch for his insurance company's Claude plugin, tagged the last commit, pushed the tag and announced the update. Claims handlers using chat on claude.ai saw no change.

His company, on an Enterprise plan, delivers the plugin through organization settings on claude.ai, and Team plans work the same way. Organization sync, the process that reads the plugin repository for members, doesn't read Git tags. A tag by itself therefore releases nothing. What members receive is the version on the repository's default branch.

Dmitri can keep tagging for his own records, but the release has to land on the default branch. After he merges it there, the marketplace syncs through that push if **Sync automatically** is on, or when an Owner selects **Re-sync**.